While debugging a wedding-planning agent that remembers each couple's preferences, a developer adds a line that prints every claimed job in full. The output includes a field called `secret` that nobody on the team created.

In Claude Managed Agents self-hosted sandboxes, that field is the work-item `secret`, also known as `ANTHROPIC_WORK_SECRET`. Anthropic issues it on the claimed work item, one per session, so the team never generates it. It posts that session's events, and it reads and writes the memory stores (Anthropic-hosted data synced into the sandbox) attached to that session.

The debug line has to go, or at least drop that field. The secret belongs only in the sandbox that serves its session. It must never land in logs, container images, or shared volumes. A worker running in-process picks the value up from the work item without extra code.